**What marketing-claims-review researches when an overlay applies**

The marketing-claims-review skill in Anthropic's claude-for-legal repository directs Claude to do research whenever copy triggers a disclosure overlay, which is a fact pattern such as a testimonial or a free trial that brings an additional disclosure regime. Claude is told to find the currently operative disclosure requirements in the applicable jurisdictions, including any platform policies and sector-specific rules. It must also verify that those requirements are current, since the skill warns that these regimes are updated frequently.